**Q: My Claude subscription already lapsed and Personal Finance won't open. How do I unlink my banks now?**

Use the connector settings on the web. Personal Finance, a US-only beta on Pro, Max, and Ultra plans, reaches banks through Plaid, a network that connects apps to banks, and the banks stay linked after a paid plan ends.

1. Click "Customize" in the sidebar (some accounts see "Plugins" instead).
2. Click "Connectors."
3. If "Plaid" is listed, open it, click the button that starts with "Unlink," and confirm.

When "Plaid" doesn't appear in that list, disconnect Claude at my.plaid.com, Plaid's own site for your connections, or contact Support.